**Why a Slack channel can be missing from Claude Tag API lists**

A channel can exist in Slack and still have no ID and no list entry in the Claude Tag API (beta, Claude Enterprise only). The same is true of a workspace. To see every channel in a workspace, a developer has to go to Slack, which keeps the complete inventory. The API lists cover only items with a Claude Tag settings record, a state that the API calls being "set up".